Before bumping dependencies, the maintainer of a film festival submission tool searches the code for `output_format` and finds two uses. One passes a hand-written dictionary describing the JSON. The other passes a Pydantic class. Which one needs editing for the Anthropic Python SDK v1.0 and later?

Only the dictionary does. In those versions, a schema dictionary given as `output_format={...}` raises a `TypeError`, and the schema belongs in `output_config` instead. The Pydantic call can stay as it is, where `client` is the SDK client:

```python
from pydantic import BaseModel

class Submission(BaseModel):
    title: str
    runtime_minutes: int

response = client.messages.parse(
    model="claude-opus-5-6",
    max_tokens=1024,
    messages=[{"role": "user", "content": "Extract the details: Low Tide runs 14 minutes."}],
    output_format=Submission,
)
```

A Pydantic model passed as `output_format=Model` to `parse()` or `stream()` needs no change and no beta header. The SDK sends it to the Claude API as `output_config`, the current structured outputs parameter.